**Signed in to AWS, yet requests complain about a missing workspace**

Logging in to AWS does not tell Claude Platform on AWS (Anthropic's API with AWS authentication and billing) which workspace a request belongs to. The workspace ID has to accompany each request explicitly. So when Claude Code fails with a missing-workspace error, the probable cause is that no ID, or an empty one, was configured. Look up your ID in the Claude Platform on AWS setup, assign it to `ANTHROPIC_AWS_WORKSPACE_ID`, and only then launch Claude Code:

```bash
export ANTHROPIC_AWS_WORKSPACE_ID=wrkspc_01ABCDEFGHIJKLMN
claude
```